`citation.cited_text.replace("\u0002", "")` is the first cleanup step that the Claude Cookbook's Citations notebook applies before searching a PDF for a passage quoted by the Claude API's citations feature. It removes `\u0002` characters from `cited_text`. A `.strip()` call then trims whitespace from both ends just before the PyMuPDF search. The notebook, which uses `claude-sonnet-5-5` and the Python SDK, shows `cited_text` values containing trailing spaces and `\r\n` line breaks.

```python
text_to_find = citation.cited_text.replace("\u0002", "")
text_instances = page.search_for(text_to_find.strip())  # page is a PyMuPDF page
```